Silently counting one fund twice overstates the book. So for near-matching positions (Fund V and Fund VI, Class A and Class I or no class, a legal suffix on one name only, or a bare identifier no source links to a name), every total and flag including both identifies the pair and shows the result if they are one fund. Where same-date figures differ, merging would create a conflict, and the advisor is asked which is correct too. Both rows count until the advisor answers the "For the advisor" question on identity. The alts-brief skill in Anthropic's Claude for Financial Advisors plugin calls these pairs unresolved.